An agent often has to find something first and then do something with what it found. Claude Platform covers such workflows by letting a developer list several Anthropic-provided tools side by side in the request's `tools` array, with each tool handling a different stage. A discovery tool such as web search supplies input, while a processing tool such as code execution works on it. None of the familiar pairings is mandatory, and pieces from different ones can be blended. These agent patterns are known as tool combinations.